**The `git` source type in `claude plugin marketplace add`**

`git` is the source type Claude Code assigns when `claude plugin marketplace add` receives one of these forms:

- `user@host:path[.git][#ref]`, cloned over SSH
- an `http://` or `https://` URL that ends in `.git[#ref]` or contains `/_git/`, including Azure DevOps URLs
- `https://github.com/owner/repo` or `https://gitlab.com/namespace/project`, or the same over `http://`, cloned after `.git` is appended

A `gitlab.com` URL with nested subgroups, such as `https://gitlab.com/group/subgroup/project`, is cloned too.

```bash
claude plugin marketplace add https://example.com/repo.git
```